Picture a Messages API agent on Claude Opus 4.5 that sends the right beta header and still shows no reasoning after its tool results. The thing to check is extended thinking: Claude Opus 4.5 and Claude Haiku 4.5 think between tool calls only if that deprecated mode is in use as well. Interleaved thinking on this pair of models takes both extended thinking and the `interleaved-thinking-2025-05-14` header.